**Q: Our COBOL still runs fine, but nobody can maintain it. Would Claude just convert the syntax line by line?**

Syntax conversion is only part of it. Anthropic's financial services guide to building autonomous AI agents says translation from COBOL to a modern language goes beyond syntax conversion, preserving business logic while modernizing the architecture. It describes Claude agents translating code while understanding the functionality embedded in it, managing version control and generating test suites.

Your situation is the one the guide starts from: "Your COBOL systems work—they're just impossible to maintain." It presents AI agents as a way to modernize such systems gradually, without risking critical operations.